Writing error handling for a logistics firm's dispatch assistant, Tomás needs his code to tell whether a rejected request came from growing too fast or from another cause. He calls Claude through the Messages API, and the 429 status alone doesn't settle it.

Anthropic's changelog entry "Claude API adds ramp limits" gives him the field to check. Ramp limits cap how fast an organization's token usage on a model can grow. When one is hit on the Messages API, the response is a 429 `rate_limit_error` with the value `ramp_limit_exceeded` in `error.details.error_code`.

Tomás can read `error.details.error_code` on each 429 and branch when it equals `ramp_limit_exceeded`. The distinction is useful because ramp limits are separate from rate limits, and this error can appear after a sharp jump in traffic even when his organization is under its rate limits.